**What to run once the MCP tunnel's stored domain is gone on Helm**

With the stored domain removed, a Helm install of a Claude Enterprise MCP tunnel can't start new pods until setup passes. Without Argo CD, one chained command upgrades the release, shows the rollout status and lists the gateway pods. It uses your recorded chart version and chart digest, and the install's own name if that isn't `mcp-tunnel`. The addition for this correction is `--set setup.force=true`, which comes after `-f values.yaml`:

```bash
helm upgrade mcp-tunnel \
  oci://us-docker.pkg.dev/anthropic-public-registry/charts/tunnel:<chart-version>@<chart-digest> \
  -n mcp-tunnel \
  -f values.yaml --set setup.force=true &&
  kubectl -n mcp-tunnel rollout status deployment/mcp-tunnel &&
  kubectl -n mcp-tunnel get pods -l app.kubernetes.io/component=gateway
```